"Update password," an option in Claude's Settings > Capabilities > Saved logins, is what to select after you change your password on a site where you saved a login for Claude to use. It changes the saved copy only, not the password on the site. It also restarts the 90 days before the saved password expires. Saved logins are in beta and rolling out gradually on Pro, Max, and Ultra plans in the US.